"But the bot has to know today's date," argues the developer of a dog-walking scheduler, after learning that the header of its system prompt prevents any reuse on the Claude API. The header also holds a neighborhood list built from a Python `set` and a leftover debug ID.

Prompt caching needs a stable prefix up to the `cache_control` breakpoint, and each changing piece has one of three remedies. Content that is needed and truly varies moves after the last breakpoint. Content that is needed but merely unstable in form is made deterministic. Content that isn't load-bearing gets deleted.

```python
areas = ", ".join(sorted(area_set))  # deterministic
system = [{"type": "text", "text": RULES + areas,
           "cache_control": {"type": "ephemeral"}}]
user_text = f"Today: {today}\n{question}"  # after the breakpoint
```

The date still reaches Claude in the user message, the list keeps a fixed order, and the debug ID is gone.